**Which same-named plugin loads in a Claude Code terminal session?**

Take several enabled plugins from different origins with identical manifest names. In a terminal session, a copy synced from claude.ai loses to all the others. A skills-directory plugin beats it but yields to an installed marketplace plugin. The marketplace install yields in turn to an enabled plugin supplied through `--plugin-dir`, `--plugin-url`, or `CLAUDE_CODE_PLUGIN_DIRS`. Above everything sits a plugin whose id is listed, with either `true` or `false`, in the `enabledPlugins` of managed settings. This ranking is Claude Code's precedence order for plugin name conflicts.